A museum's oral-history exhibit planner feeds long recording transcripts to Claude Haiku 5.5 and has automatic summarizing switched on with nothing customized. Its builder wants to know how often requests land in the pricier tier anyway.

Left at its default, compaction at a token threshold on the Messages API waits until the prompt reaches 150,000 tokens. Claude Haiku 5.5's long context prices begin above 100,000 prompt tokens, so the turns between those two numbers pay more. Anthropic counted them on October 21, 2026: in sessions of 45 requests, with a 5,000-token system prompt and 10,000 tokens of filler in every user turn, 15 replies per session had prompts over 100,000 tokens. That is a third of the replies. A lower trigger closes the gap; at 90,000, no prompt in the same test exceeded 97,269 tokens.